**Four `error.type` values for a failed workflow run**

An `error` result ends a workflow run (an execution of an agent-written program) in Claude Managed Agents (beta):

```json
{"type": "error", "error": {"type": "timeout_error", "message": "..."}}
```

- `timeout_error`: the lifetime limit was reached.
- `program_error`: the code failed, a workflow rule other than a limit was broken, or a thread failed or couldn't be created and the workflow let that end the run.
- `thread_limit_error`: the limit on agents a workflow starts was exceeded.
- `unknown_error`: the server couldn't continue, or another server limit on workflows was exceeded.